Elena's MCP (Model Context Protocol) server classifies support tickets by asking the client's model, then parses free text with fragile regular expressions. She needs replies in a fixed shape.

SEP-1577, Sampling With Tools, created 2025-09-30, described the most common workaround: supply one tool and set `tool_choice: "required"`, which guarantees a tool call whose inputs match that tool's input schema. The SEP enables this for `sampling/createMessage`, where the server puts a single tool in `tools` and adds:

```typescript
toolChoice: { mode: "required" }
```

These params require the client's `sampling.tools` capability. Elena reads her data from the `input` of the returned `tool_use` content. One limit applies: tool inputs must be an object with properties, so she has to pick at least a name for her output, and that name interacts with her prompting.